**The `invites` resource of the Claude Admin API**

`invites`, reached in the Anthropic Python SDK as `client.beta.organization.invites`, handles invitations to an Anthropic organization. Its `create()` method invites one person, taking the recipient's address as `email` and the organization role as `role`.

```python
client.beta.organization.invites.create(email="user@example.com", role="developer")
```

The Admin API manages the organization itself and does not send messages to Claude. SDK support for it began with the releases of August 26, 2026.